**What stands between Claude and the internet**

While drawing a network diagram for her team, a developer at a podcast hosting company gets stuck on one arrow. Producers ask Claude in a channel whether the audio CDN is up, Claude runs `curl` against its status host, and she doesn't know what decides whether the call succeeds.

In Claude Tag, that request goes through Agent Proxy, which is Claude Tag's network layer. Domain entries, the rules in a Claude Tag Bundle that name hosts, determine the outcome when they match. An allow entry that matches the request lets it through, and a matching block entry refuses it. To let the status check pass, she adds an allow entry for the host to a Bundle attached to that channel or its workspace. The Claude Tag API for doing so is a beta limited to Claude Enterprise organizations.